`BetaSkill` became the name of the Skill object in the Anthropic Go SDK's beta Skills service with version 1.68.0 (2026-08-27). It is what `client.Beta.Skills.New()`, `Get()` and `List()` return. One type replaced three per-method response types, and skill versions were given new types too:

```
BetaSkillNewResponse      -> BetaSkill
BetaSkillGetResponse      -> BetaSkill
BetaSkillListResponse     -> BetaSkill
BetaSkillVersion*Response -> BetaSkillVersion / BetaDeletedSkillVersion
```